**A registration request that names the bucket but not its holder**

Other customers' data can land in a customer-held bucket that was connected with nothing to say whose it is. You also can't repair the omission by adding that detail afterward. Before you submit a connection for an Amazon S3 or Google Cloud Storage bucket in Enterprise Frontier Safeguards (EFS) on Claude Platform, confirm that one setting is present: the customer's user profile.